A device that an IT administrator already connected to Claude for Government may one day launch Claude Desktop straight to the sign-in screen. The likely cause is that the user's Claude for Government session is over. While the app is in use, the same condition surfaces as wording like **Couldn't verify your sign-in** or **Your session has expired**, shown with a **Sign in again** button. Having the user complete sign-in once more resolves it.